**Q: Our offboarding job archives each departing user's vault in Claude Managed Agents. That cascades to the credentials stored inside, right?**

No. Archiving a Managed Agents vault, the container for an end user's credentials such as a GitHub token, does not automatically archive the credentials it holds. Credentials have a separate archive endpoint, and your job has to call it. For a clean sweep, archive the credentials first and the vault afterwards. With the Anthropic Python SDK the order looks like this:

```python
client.beta.vaults.credentials.archive(credential.id, vault_id=vault.id)
client.beta.vaults.archive(vault.id)
```

If a vault contains several credentials, repeat the first line for each one, passing the same `vault_id`, before running the second line.